Thinking validity in kept turns is a concern of keep-tail compaction, the Claude Messages API beta in which older turns become a summary and recent turns follow it unchanged. It applies when two things are true together: the application sends thinking blocks back, and the model has preserved thinking. In that situation the thinking in the kept turns remains valid only under the conditions for kept thinking. One of those conditions limits where the cut, the line between summarized and kept messages, is allowed to fall, so the cut point is no longer a free choice.